**`interleaved-thinking-2025-05-14` has no role under adaptive thinking**

`interleaved-thinking-2025-05-14` belongs in the betas of a Claude API request only when extended thinking (the mode with `budget_tokens`) needs thinking between tool calls, and that works on certain models only. Adaptive thinking, set with `thinking.type` `"adaptive"` on models such as Claude Sonnet 4.6, includes interleaved thinking with no beta, so thinking between tool calls is always possible. Delete the identifier from the request's betas as part of the migration.